A skill in Claude is a written procedure Claude follows for one task. Saving a finance request as a skill lets you run it for any cost center. In the chat where you made the request, send a message like this:

```
Save this request as a skill called variance-commentary. It should ask which cost center, month, and export to use, and keep the rest of this request as it is. It should not send or post anything.
```

When Claude finishes, save the skill. If skills are off for you, reuse your first message instead.